Measure and Fix are steps three and four of `/claude-api preserved-thinking-migration`, a subcommand of the `claude-api` skill in Claude Code. Measure replays sessions captured from your integration with `"drop_block"` and reports which conversations lose `thinking` blocks, at which turn, and why. Fix replaces each edit to the request history (the `system` prompt, `tools`, and earlier messages) with the matching pattern from the "Change tools or instructions without failing the prefix check" documentation. The skill measures again after every individual fix.